The MCP tunnel releases page is where the chart version and the three digests for a Claude Enterprise MCP tunnel deployment come from. Each digest starts with `sha256:`. The registry is the wrong place to take them from, because older signed releases also pass the signature check. The releases page also gives the new value for cosign's `--certificate-identity-regexp` flag if the signing identity changes.